A genealogy app turns family records into short biographies. Its TypeScript service runs on laptops, on Google Cloud and on one older machine elsewhere, and a developer has begun writing a separate login routine for each.

On Claude Models on Google Cloud (Anthropic managed), the Anthropic-operated Claude API reached through a Google Cloud project, one constructor covers every case. The beta client gets its Google access token from Application Default Credentials:

```typescript
import { AnthropicGoogleCloud } from "@anthropic-ai/google-cloud-sdk";

const client = new AnthropicGoogleCloud();
```

Only the environment differs:

- A laptop uses `gcloud auth application-default login`.
- A workload on Google Cloud uses its attached service account.
- A machine holding a key file names it in `GOOGLE_APPLICATION_CREDENTIALS`.

Google's Workload Identity Federation and service account impersonation feed Application Default Credentials as well. Whichever identity ends up making the calls must hold `roles/claude.user` on the project, and the project and workspace ID must be configured.